`$client->beta->sessions->events->list($session->id)` lists the events of a Claude Managed Agents session in the PHP SDK. Chaining `->pagingEachItem()` onto it yields the events one at a time, each with fields such as `$event->type` and `$event->id`. This is the way to poll a session for its events as an alternative to holding a live stream open.

```php
foreach ($client->beta->sessions->events->list($session->id)->pagingEachItem() as $event) {
    echo "{$event->type}: {$event->id}\n";
}
```